A developer at a piano-tuning agency deletes what looks like a redundant line from a Ruby appointment planner, reasoning that Claude thinks by default anyway. The planner can be pointed at several Claude Opus versions, and the line was:

```ruby
thinking: { type: "adaptive" }
```

Whether it was redundant depends on the model. On Claude Opus 5, Claude Opus 5.5, Claude Opus 5.6 and Claude Sonnet 5.6, leaving out `thinking` is equivalent to sending `{ type: "adaptive" }`, so nothing changes. On Claude Opus 4.7 and Claude Opus 4.8, leaving it out means no thinking, so the deletion turns reasoning off for those two.

Since an identical `client.messages.create` call in the Anthropic Ruby SDK behaves differently across these versions, the planner should keep the line if it wants thinking everywhere. All six models use adaptive thinking.